**URL and headers for removing a vault on AWS**

A team working on Claude Platform on AWS removes a vault by sending a SigV4-signed `DELETE` request to a URL that contains the AWS region and the vault ID:

```
DELETE https://aws-external-anthropic.$AWS_REGION.api.aws/v1/vaults/$VAULT_ID
anthropic-version: 2026-10-21
anthropic-beta: managed-agents-2026-04-01
anthropic-workspace-id: $ANTHROPIC_AWS_WORKSPACE_ID
```

The region sits in the host name, the vault ID ends the path, and the workspace ID goes in a header. This is the AWS form of the beta Delete a Vault endpoint.